**My `env` values in Claude Code settings work in the terminal but some seem ignored in the Claude Desktop app. Why?**

When the Claude Desktop app or a self-hosted environment runner starts the session, Claude Code disregards the `env` value for most variables that are already set at session start. The existing value stays.

Desktop's local **Code** tab sessions have an exception for administrators. Managed settings from an admin source can still override some of those variables, `CLAUDE_CODE_AUTO_COMPACT_WINDOW` being one. On Claude Code v2.1.314 or later, those managed settings can also override some TLS trust variables, for example `NODE_EXTRA_CA_CERTS`.